A developer building a travel-planning chat on Claude Managed Agents notices that the window stays blank while the agent writes an itinerary, and then the whole reply appears at once. Users assume the app has frozen.

This is the default behavior of the session event stream. Assistant text arrives as buffered `agent.message` events, and each one is emitted only after the model request that produced it has finished. Nothing of the text is visible before that point.

The feature that fits is live previews, which let the client render the text incrementally while the model is still generating it. The developer opts in by adding the `event_deltas[]` query parameter to the stream connection:

```
GET /v1/sessions/{id}/events/stream?event_deltas[]=agent.message
```

The itinerary can then be shown piece by piece as it is written.